Starting from an empty folder, a freelancer is building a PHP menu-description writer for a food-truck collective. Later on, the descriptions should appear while Claude writes them. He wants one install command that will not need revisiting when that day comes.

This Composer command installs the Anthropic PHP SDK along with Guzzle 7:

```bash
composer require "anthropic-ai/sdk" "guzzlehttp/guzzle:^7"
```

The second package is there because the SDK does its HTTP work through PSR-18, the PHP standard interface for HTTP clients, and automatically discovers any PSR-18 client that is installed. Guzzle is the recommended choice: the SDK configures it for streaming with no additional setup. With a client that buffers responses, streamed events would all show up together when the response completes. The project must also run on PHP 8.1.0 or higher, which is the SDK's minimum version.